**How do I confirm Claude Code is actually using our launcher?**

Run `/status` inside a session and look at the Self-exec entry. It shows the launch command that Claude Code resolved from `CLAUDE_CODE_PROCESS_WRAPPER` or the `processWrapper` setting, and it warns you when the running background service doesn't match that command.

From the shell, this prints the same information:

```bash
claude daemon status
```

The shell command remains useful after you unset the variable. At that point `/status` no longer shows the Self-exec entry, but `claude daemon status` still reports. Do this check after every deployment, because versions before v2.1.208 ignore the variable, and versions before v2.1.210 ignore the `processWrapper` setting without reporting an error.